If an agent's push is refused on a self-hosted Claude Managed Agents server, the kind of push is the first thing to check. Branch deletions and changes to anything but a branch, tags included, are always rejected. For an ordinary branch update, the target has to be permitted by the operator, either by its full name under `refs/heads/` or by a parent entry ending in `/` that covers all branches beneath it. Those entries go in `git.allowed_push_refs` (`CMA_GIT__ALLOWED_PUSH_REFS`). While that setting is absent, no push is allowed at all.